**Why Claude Code might use `us-east5` when you set another region**

A stray slash, dot, or space in a region value makes it stop looking like a region or location name, and Claude Code on Google Cloud's Agent Platform, formerly Vertex AI, handles such a value as though it were unset. For a per-model override in the `VERTEX_REGION_CLAUDE_*` family, the next choice is whichever variable its environment variables reference row names, if any, followed by `CLOUD_ML_REGION`. The value `us-east5` is the fallback when the malformed variable is `CLOUD_ML_REGION` itself.